Picture a chat application that rewords an old user message and then resends the history, thinking blocks included, through the Messages API. On Claude Sonnet 5.6 that request can fail with a 400 error, because content placed before returned thinking blocks must be left as it was. Developers arriving from Claude Haiku 5.5, Claude Sonnet 5 or Claude Sonnet 5.5 should look for this pattern early, since a leading change for them is that Claude Sonnet 5.6 by default rejects edits to earlier turns.